**`browser_toolset_20260801`: starting a browser use loop**

`browser_toolset_20260801` is the `type` of the `tools` entry that gives Claude the browser use tool in a Messages API request. The entry has no `name`, and other tools can optionally sit beside it. Pair it with a user prompt that calls for working with webpages, and the loop of browser calls and results can begin. With the Python SDK:

```python
client = anthropic.Anthropic()

response = client.messages.create(
    model="claude-opus-5-6",
    max_tokens=2048,
    tools=[{"type": "browser_toolset_20260801"}],
    messages=[
        {
            "role": "user",
            "content": "Open example.com/docs and tell me how to get started.",
        }
    ],
)
```